Aisha, a site reliability engineer, opened Claude Code on a train just as the connection dropped. Four of her MCP servers, the connections that give Claude extra tools, failed to come up, and a fifth was waiting for sign-in. Once she was back online, she did not want to retry each one separately.

Claude Code 2.1.284 (September 28, 2026) added a single command for this case:

```
/mcp reconnect all
```

It retries at once every MCP server that failed to connect or needs authentication, so it covers all five of Aisha's servers. The release added the command for the interactive terminal, so she types it at the prompt of her running Claude Code session. Running `claude --version` tells her whether her installation is 2.1.284 or later.